`denyWrite` is the sandbox runtime setting for blocking writes, and it takes precedence over `allowWrite`. Use it when running Claude Code through `@anthropic-ai/sandbox-runtime` (a beta research preview), because your write grants still include other paths that Claude Code loads configuration from, beyond those the runtime denies on its own. If those paths stay writable, a sandboxed session can persist hooks, permission rules, or MCP servers that run unsandboxed at your next Claude Code launch.